**Worked example: verifying flagged cells in a tabular-review workbook**

Suppose a lawyer opens an Excel workbook produced by the tabular-review skill of the corporate-legal plugin (anthropics/claude-for-legal, Anthropic's GitHub repository). The workbook follows the skill's Excel Output Spec, and its main grid is the `Review` sheet, with one row per document.

The cell fills tell her the state of each answer. Most cells in one column have no fill, which marks them as `answered`. Two cells are light gray (`#EFEFEF`), the color for `not_present`. Three are light yellow (`#FFF2CC`), a color shared by the `unclear` and `needs_review` states.

To work through the yellow cells she turns to the `Flags` sheet, which the spec calls the verification work queue. Her three cells appear there as three rows, since the sheet has one row for each cell flagged `unclear` or `needs_review`. Each row shows Document, Column, State, Value (if any), Quote, Location and Note. Because `Flags` is sorted by column, the three rows sit together and she can batch the similar judgments.

She finds no confidence percentage anywhere in the grid. The spec tells Claude not to write such a column, holding that a percentage is not information and that the state plus the quote is the signal. Her check rests on the quoted language and its location.

Back on `Review`, she records her conclusions in the `Verified` column that follows the data column and its hidden `_source` column. It arrived blank, because filling it is the reviewer's job, and its dropdown offers `✓`, `✗` and `?`.